**Domain-specific instructions shared across client applications**

A Model Context Protocol (MCP) server has its own domain and its own capabilities, and instructions can be written to fit them closely. Once those instructions are defined on the server, more than one client application can draw on them. These two benefits, known as specialization and reusability, belong to MCP prompts, which are templates written in advance by the server's author.